A podcast producer requested a copy of his Claude chats and expected a large archive. The emailed link gave him one small file named `manifest.json`, and he concluded that his history was gone. That file is a possible result of a Claude data export, the copy of account data requested from Settings > Privacy. When only `manifest.json` downloads, it contains the links to the actual data.

He opens the file to find those links. While signed in to the same Claude account that the export belongs to, he opens one link, lets that file finish downloading, and only then opens the next. Afterward he unzips each downloaded ZIP file into its own folder, because files with the same name may overwrite each other.